What buyers have paid to acquire similar companies can serve as a basis for valuing a business. Deal prices of this kind capture strategic value and the control premium, meaning the markup of the offer over the target's stock price before the announcement. Valuing a company from such merger and acquisition prices is called precedent transactions analysis, and it is described in `valuation-methodologies.md`, the reference file of the initiating-coverage skill within Anthropic's anthropics/financial-services GitHub repository.